**Reading Versus Changing: Two Kinds of Work in the WorkOS Connector for Claude**

The WorkOS connector in the Claude marketplace supports both querying data and taking action in a WorkOS workspace. The table sets the two side by side.

| | Querying data | Taking action |
|---|---|---|
| What it covers | Organizations, users and memberships, SSO (single sign-on) connections, Directory Sync directories and users, roles, permissions and groups (RBAC, role-based access control), audit logs and events, AuthKit applications, domains, webhooks and more | Creating and updating organizations, managing users and memberships, configuring connections, and other administrative operations |
| Role limit | Scoped to what the user's role allows | Scoped to what the user's role allows |
| Admin restricts the connector to read-only | Remains available | Not available |
| Admin disables the connector | Not available | Not available |

Organizations, users, memberships and connections appear in both columns, so Claude can look at them and also act on them. One safeguard belongs on the action side: anything destructive or billing-sensitive needs explicit confirmation before it runs.

The last two rows reflect the choices open to admins, who may either turn the connector off or hold it to read-only use. The role limit applies at all times, whichever kind of work is requested.

All of this is delivered through a set of four tools, named `query`, `mutate`, `list_operations` and `whoami`.